Some Claude Code errors carry their own repair step. In a Remote Control session, one such case is a notice that something, or several things, did not run on the user's machine. The user should do what the notice itself says. This kind of notice can be recognized by the wording `wasn’t run on your computer` or `weren’t run on your computer`.